# Recipe: saving a mixed tool exchange so the conversation can go on

**Goal.** Keep a valid history after `claude-opus-5-6` calls `web_fetch` (a server tool that the Claude API runs) directly, alongside one of your client tools, using the Anthropic Python SDK. Here `response` is the first reply, `tools` is the array it was requested with, and `tool_results` holds one `tool_result` per client `tool_use` block.

**Step 1: resume, then record all three messages.**

```python
if response.stop_reason == "tool_use" and tool_results:
    messages = [
        *messages,
        {"role": "assistant", "content": response.content},
        {"role": "user", "content": tool_results},
    ]
    continuation = client.messages.create(
        model="claude-opus-5-6", max_tokens=4096, tools=tools, messages=messages
    )
    messages.append({"role": "assistant", "content": continuation.content})
```

The order is assistant, user, assistant, as with any tool-use exchange, and later requests carry all of it.

**Step 2: know what the continuation contains.** Its first block is the `web_fetch_tool_result`. Inside, `content` is a `web_fetch_result` carrying the `url` and a `document`. In a plain-text fetch, for example, the document's source has type `text` and `media_type` `text/plain`, with the page text in `data`. Claude's newly written text follows, and the response has a fresh `stop_reason` such as `end_turn`.

**Step 3: link call and result by ID.** The continuation does not repeat the `server_tool_use` block, so the call lives in the first assistant message and its result in the second. Position says nothing about which belongs to which. Take the result's `tool_use_id`, for instance `srvtoolu_01HxbWnMRmbWyMfUtJKC45rA`, and find the `server_tool_use` block whose `id` equals it.